Turning ideas into production-ready apps, and doing so faster, is the purpose that one claude.com marketplace listing gives for the product it presents. The listing classes that product as an AI-powered app builder. The product is Base44, and the wording comes from the page for its connector, through which Base44 apps can be built and managed from Claude.